A research project at a publishing house has ended. Months earlier, Priya, the operations analyst, had given the project group its own setting on a plugin that the company owns. Now she wants that setting gone, not edited.

In the Claude API, she uses Remove Plugin Installation Setting. Installation settings say which members an organization-owned Plugin is for, and this endpoint removes the Plugin's own installation setting. The request uses `DELETE`, with the Plugin's identifier and a target in the path:

```
DELETE /v1/organizations/plugins/{plugin_id}/installation_settings/{target}
```

The removal works at either of two scopes: the whole organization or one RBAC Group. Priya's case is the second, since she is clearing the setting for the project's RBAC Group. Had she wanted to change the setting instead, Set Plugin Installation Setting would do that with `POST` on the same path.